An electrical contractor has picked three people to interview out of 40 and plans to answer the rest when things calm down. The hiring-screener skill in Anthropic's small-business plugin treats that plan as a failure it calls silence. Its bad example is to send the three invites and deal with the other 37 later, "which means never."

The skill holds that a two-week no-reply costs more goodwill than any decline. The candidate tells people, and in a trade in a mid-size town that reaches the person the owner wants to hire next year.

Claude is therefore told to draft all 40 replies in the same pass. Declines go out as soon as the decision is real, not when the role closes. Drafting is separate from sending, which still waits for the owner's approval.